**What Anthropic publishes about how Claude Fable 5.2 is deployed**

A developer who studies Claude Fable 5.2 (`claude-fable-5-2`) from the safety and deployment side has two published documents to read and one runtime behavior to plan for. The table matches each question to its answer.

| Question | Where the answer lies |
| :---- | :---- |
| How was the model evaluated for safety, and what deployment decisions were made? | The system card |
| What system prompt does the model use on claude.ai and the Claude apps? | The system prompts part of the Claude Platform release notes |
| What can an application do after a classifier refusal? | Handle the refusal and retry on another Claude model |

The names "system card" and "system prompt" sound alike, but they refer to different things. The system card is a report of safety evaluations and deployment decisions. Claude Fable 5.2 does not have one to itself: the same card also covers Claude Mythos 5.2, which shares its specifications and pricing and is offered only to organizations verified through Anthropic's verification programs, such as the Cyber Verification Program.

The published system prompt is the text that Claude Fable 5.2 runs with in Anthropic's own products, namely claude.ai and the Claude apps. Someone curious about those instructions can read them in the release notes.

Classifier refusals are the part that shows up in application code. When a request to Claude Fable 5.2 ends in one, the application can fall back, which means sending the request again to a different Claude model.